An app that lets people sign in with Claude (currently in beta) needs a way to tell a real ID token from a forged one. Anthropic's signature on the token provides that check. Every ID token issued from a Claude sign-in carries it, produced with either the ES256 algorithm or the RS256 algorithm, and those are the only two choices.